Understanding how views shift over time is the reason Anthropic may look at one person's answers across several studies instead of treating each study in isolation. Someone who joins a second or later study may therefore have their responses analyzed jointly. This possibility is part of the terms that govern Anthropic Interviewer, the research survey tool, for sessions completed on or after March 23, 2026.